For dynamic workflows in Claude Managed Agents, the status under zero data retention (ZDR) is "Not eligible." Dynamic workflows is the beta feature that lets an agent write a workflow, meaning a program that runs many agents and combines their output, and then start runs of it. A single exception is stated: self-hosted Managed Agents under Legacy ZDR. Sessions are stateful resources whose transcripts persist until you delete them.